# Questions and answers: private keys in Claude Tag credentials

A credential in a Claude Tag bundle lets Claude call a service without seeing the secret. These answers concern key-based credentials created with the Claude Tag API, a beta available on Claude Enterprise plans.

**My service uses the OAuth 2.0 JWT bearer flow. Can the API handle it?**
Yes. Set `auth.type` to `oauth2_jwt_bearer`, the type that holds a private key for that flow.

**Which fields does it need?**
It needs `private_key`, `token_endpoint`, `issuer` and `audience`, all placed beside `type` in the `auth` object. You may add `subject`, `scope` and `jwt_lifetime_seconds`.

**Does that mean every OAuth credential works through the API?**
No. An OAuth sign-in is a different type, and it is read-only in the API. You can list it there, but you add, change or delete it in claude.ai.

**In what format do I send the key?**
Send it as a JSON string. This applies to `private_key`, and to the `key` field of a `gcp_service_account_key` credential, which holds the text of a Google Cloud service account's JSON key file.

**How do I turn a file into a JSON string with curl?**
When the request body is a shell heredoc (`-d @- <<EOF`), call `jq` in place of the value:

```bash
"key": $(jq -Rs . key.json)
```

**Can I fetch the private key from the response afterward?**
No. The response to adding a credential never includes the secret. It does include the credential's `id`, which you need for later changes.

**Who can use the credential?**
Anyone who can work with Claude where the bundle applies can have Claude use it, so grant the key only the access Claude needs.